`GheConfigurationCreated` is the Compliance API object for the `ghe_configuration_created` activity, returned by `GET /v1/compliance/activities` when an admin created a GitHub Enterprise (GHE) configuration. Alongside `ghe_configuration_id`, it has three descriptive fields, each optional and nullable:

- `display_name`: the name given to the configuration
- `hostname`: the hostname of the GitHub Enterprise instance
- `port`: a number holding the custom port, if the port is not the HTTPS default